**Fitting IP ranges to the servers behind your tunnel**

Start from the addresses of the servers that your Claude Enterprise MCP tunnel routes to, then work out the smallest ranges that contain them all. If the only routed server is at `10.0.12.7`, the reference value `10.0.0.0/8` spans far more than needed, and a single-address range is enough:

```yaml
upstream:
  allowed_ips:
    - 10.0.12.7/32
```

Narrow ranges are the stack's defense against server-side request forgery. On Docker Compose, you record them in `config/mcp-proxy.yaml` under `upstream.allowed_ips`.